Web fetch in Managed Agents on Claude Platform is part of the agent toolset. Once the toolset is added, the tool is on by default, so the agent can retrieve webpages and PDF documents. Domain lists and `max_content_tokens`, which limits fetched content, are configured on the toolset's `web_fetch` entry. The domain lists there take no paths.